A week after a university department rolled Claude out through its device management system (MDM), help desk analyst Rafael starts getting tickets that quote a terse message: "The parameter is incorrect."

With Claude Desktop for Windows, this error after an MDM deployment usually means that the in-app updater and the MDM have both registered the package, leaving duplicate entries under the Claude package family.

The fix is to pick a single update owner, and Rafael's team has two options. They can let the MDM manage versions by setting the `disableAutoUpdates` policy to 1 and pushing new MSIX builds themselves. Alternatively, they can let Claude Desktop manage versions: leave the policy unset, deploy once through a Win32-wrapped `Add-AppxProvisionedPackage` install, and use a detection script that checks `Get-AppxPackage -Name Claude` for a version greater than or equal to the provisioned one.